A developer at an academic publisher is filling out a hardware request. Her manuscript review product runs on self-hosted Claude Managed Agents, where an agent writes a script that starts one reviewer agent per paper, frequently close to 128 at a time. She copied "4 vCPUs, 8 GiB" from another team's request, but her product also uses the Files API and theirs does not.

Her memory figure needs to be higher. The reviewer agents come from dynamic workflows (beta), and each server runs up to 128 workflow agents at once under the default `scheduler.max_concurrent_turns`. When runs often approach that number, the recommended size is 4 vCPUs and 8 GiB of memory per server, plus 1 GiB if the Files API is in use.

She should request 4 vCPUs and 9 GiB of memory for each server. The Files API addition applies to memory only.